What may count toward a job applicant's score when Claude screens resumes for a small business? Only what the job post asks for: its stated skills, experience and requirements, together called the rubric. Anything else is kept out of the number. That constraint is the fair-screening rule of the hiring-screener skill, part of the small-business plugin that Anthropic keeps in the anthropics/knowledge-work-plugins repository on GitHub.